**What's the `migrate` container in the self-hosted Claude Managed Agents Compose stack? It isn't running, and I'm not sure whether that's bad.**

It's a one-time job, so stopping is what it's supposed to do. The `migrate` container creates the database tables, and the server starts only after that container has exited with status `0`. What matters is how it exited: a clean `0` lets the server proceed, and without it the server doesn't start.

That makes its log the place to look whenever the server never comes up:

```bash
docker compose logs migrate
```